A social media intern is researching a brand whose name carries an accent mark, and she isn't sure whether typing it without the accent, or pasting the shop's web address, will still find it.

QuickDesign's v0.5.3 search fix makes Spy Brands, its competitor ad library, handle diacritics and prefix/suffix wrapping. With the fix, `flufie`, `myflufie` and `https://myflufie.com` all match `Flufié`.

The backend service in use, called the BFF, may not have deployed v0.5.3 yet. For brand names with unusual characters, the QuickDesign skill therefore tells Claude to try a few variants before declaring a real miss:

```bash
quickdesign spy brands --search "flufie"
quickdesign spy brands --search "flufié"
quickdesign spy brands --search "myflufie"
```

If all three searches return `[]`, the skill treats the brand as genuinely not indexed.